If a document stored in Google Drive contains embedded images, Claude does not process them, because it extracts text content only when it reads a Drive file. The readable formats include Google Sheets, Google Slides, PDFs, images, and MS Office files, and Google Docs can be searched and retrieved. Checking a file's permissions, listing what recently changed in the Drive, and previewing a file or its metadata with no prior search are also possible. All of this is the work of Claude's Google Drive connector.